**An agent that already knows the team's procedures**

Priya maintains a documentation toolchain. She has been opening every automated run by telling her agent to list directories and look for review instructions before doing anything useful.

Claude Managed Agents (beta `managed-agents-2026-04-01`) removes that step when the instructions are repository skills, meaning folders stored as `.claude/skills/<name>/SKILL.md` at the repository root. When a session mounts a GitHub repository, the harness scans that directory at session start and places each skill's name, description and sandbox path in the agent's system prompt.

If Priya mounts `anthropics/claude-cookbooks` for an agent running `claude-sonnet-5-5` and asks "What skills are available to you in this repo?", the agent names `cookbook-audit` and the path of its `SKILL.md` without exploring any files. Discovery works only on Anthropic-hosted environments (`anthropic_cloud`), because self-hosted sandboxes do not clone GitHub repositories.